A designer checking a chart of a transaction with many token movements worries that the amounts will overlap each other or run into the shapes. The tres-tx-story skill, from the TRES Finance plugin for Claude Code, gives Claude label placement rules marked "no exceptions" for the arrows in its transaction diagram:

```
Label x = midpoint_x of arrow (191 for outflows, 457 for inflows)
Label y = arrow_y - 12
text-anchor = "middle"
font-size = 10.5px
font-weight = 500
```

Each label therefore sits 12px above its arrow, centred on the arrow's midpoint. Two prohibitions go with this. No two labels may share the same y coordinate; arrows 34px apart produce labels 34px apart, which the skill deems sufficient. And `text-anchor="start"` is never used for labels that fall near node edges, which are always anchored `"middle"` at the midpoint x.